**I created an S3 bucket for EFS on Claude Platform. What's the order of steps in the Console to get a workspace using it?**

There are two stages, connecting and selecting, for Enterprise Frontier Safeguards (EFS, in beta).

1. Connect the bucket under **Storage destinations** on the Data retention page in the Claude Console. A bucket connected there is called a storage destination.
2. Select that storage destination for the workspace, under **Sealed Safety Data storage** or under **Safety Case and Transcript storage**.

The first setting is for encrypted Sealed Safety Data, and the second is for Transcripts and Safety Cases that your team can read. If the workspace uses both settings, choose the same bucket in each.